A fitness-coaching service expects thousands of members. The plan on the whiteboard has one big pool for everything the agent remembers: each member's preferences, general exercise knowledge, and notes for a seasonal challenge.

Claude Managed Agents recommends splitting that pool. Memory stores, the beta feature that lets agents keep information between sessions, each have their own limit of 10,000 memories, and a store at the limit rejects new memories. A single general-purpose store spends that one allowance on all members at once. Smaller, purpose-built stores reduce the chance that any one fills up.

The recommended split is one store for each user, one for shared domain knowledge, and one for project-specific context. Here that means a store per member, a store for exercise knowledge, and a store for the challenge. Sessions that only consult the exercise knowledge don't need `read_write` access to it.